**Availability of tasks in Claude's voice mode**

Giving Claude tasks in voice mode means asking it, in a spoken conversation, to make or update things like documents, presentations, and spreadsheets while the user keeps talking. The capability is available on Pro, Max, Ultra, and Team plans, and it works on Claude Mobile, Claude Desktop, the web, and CarPlay. It isn't available on Free or Enterprise plans, nor in Claude for Apple Watch.